Picking a platform for an agent that should run at fast speed narrows to a pair of choices. On the Claude API, Claude Opus 5.5 is available and Claude Opus 5 is in research preview. On Claude Models on Google Cloud (Anthropic managed), Claude Opus 5.6 and Claude Opus 5.5 are both available. Those are the listings for fast mode (faster inference on the same model) through Managed Agents. Microsoft Foundry and Claude Models on Google Cloud (Google managed) have no such listing, since their fast mode entries cover the Messages API alone.